The owner of a custom-bicycle shop asked for fitting advice that types itself out on the kiosk screen. A contractor added the option in Python, guessed the value `"message"`, and now every stream request fails with a 400 error that names `event_deltas`.

That parameter turns on event deltas, the beta feature of Claude Managed Agents (beta header `managed-agents-2026-04-01`) that previews response text while the model generates it. It accepts exactly two values, `agent.message` and `agent.thinking`, and any other value returns a 400. An error naming `event_deltas` therefore means that the request should be compared against those two strings.

```python
with client.beta.sessions.events.stream(
    session.id, event_deltas=["agent.message"]
) as stream:
    for event in stream:
        if event.type == "event_delta":
            print(event.delta.content.text, end="")
```

Over raw HTTP the parameter is written `event_deltas[]`, repeated once per event type. A request with more than 100 values also returns a 400.